Wei inherited a folder of Claude Code helper definitions from a colleague who left the analytics team. One helper loads and answers, but a setting in its file seems to do nothing, and she can't spot the typo by eye.

These files define subagents, specialized assistants configured with YAML frontmatter. Claude Code ignores a frontmatter field it doesn't recognize and reports no error, so the clue is in the debug log. To find a misspelled top-level field in a subagent that loaded, Wei starts Claude Code from her shell with:

```bash
claude --debug
```

She then opens the log at `~/.claude/debug/<session-id>.txt` and searches for `does not recognize or apply`. Once she finds the field, she corrects it, remembering that multi-word names use camelCase, like `maxTurns`. This method requires Claude Code v2.1.296 or later. A subagent file that didn't load at all is a separate problem.